**Intake rules for incoming ZDR requests**

These rules sort requests at a Claude Platform vendor that Anthropic has told to have its customers ("end customers") apply directly for zero data retention (ZDR) on Covered Models. They assume the standard case. A vendor on a cloud platform, or one whose end users can't direct or prompt the model, takes a different route and reads Anthropic's guidance for that case first.

**Rule 1: the requester buys API access from you.** That company has a `passthrough` user profile and can't get ZDR by this application. Send no enrollment link.

**Rule 2: any condition fails.** The applicant must be an established company that Anthropic can verify from public records, with a direct agreement with you, using your product for its own internal business use. Missing one of the three means the application isn't for that company.

**Rule 3: Anthropic already approved the company.** It links the user profile you created for it and doesn't apply again.

**Rule 4: a first-time applicant.** Find out who administers its Anthropic organization, because only an admin can apply. A company with no organization creates one from the enrollment link.

**Rule 5: the customer needs only ZDR.** Tell it to expect the Enterprise Frontier Safeguards application under **Programs** in the Verification Portal. ZDR-only applicants fill in that form too.

**Rule 6: the customer wants ZDR and Enterprise Frontier Safeguards.** Treat these as two tracks. ZDR follows the end-customer application path. Enterprise Frontier Safeguards follows its own onboarding process for customers who apply to Anthropic.